Single sign-on (SSO), multi-factor authentication (MFA) and a connected app's own sign-in rules are not among the things Claude checks when it connects a member to a plugin automatically at login. What Claude looks at is organization membership, with email as the basis for matching members. Anthropic described this behavior on November 3, 2026 for plugin auto-connect, a beta on eligible Team and Enterprise plans.